The team-habits checklist in Claude Academy's "Introduction to Claude Tag" course is answered for one channel. You keep a single one of your channels in mind while going through the rows. The recommended pick is whichever channel sees your team pass the most work to Claude, though that is an ideal rather than a requirement, so another of your channels also works.